A growth marketer has drafted a launch email and three ad taglines, and she wants to know whether any of the wording could cause legal trouble before it ships. Her company uses the Product Counsel plugin (`product-legal`) from Anthropic's claude-for-legal GitHub repository, and its marketing-claims-review skill covers this job. The skill reviews marketing copy, such as landing pages, emails, ads and taglines, for claims that need substantiation, reframing or cutting.

She can ask in ordinary words. The skill is meant to trigger on requests like "review this marketing copy", "check these claims", "can we say this" or "is this puffery or a problem", and also when marketing content is pasted in. What comes back is a draft for attorney review and not a legal conclusion, so a lawyer still verifies it and decides.